The `federation` namespace in Anthropic's SDKs groups two Workload Identity Federation resources of the Admin API: issuers, which register OIDC identity providers, and rules, which bind an issuer to a service account. It is nested under the organization accessor, and its spelling follows the language.

```
C#, Go      client.Organization.Federation.Issuers
            client.Organization.Federation.Rules
Java, Rust  client.organization().federation().issuers()
            client.organization().federation().rules()
PHP         $client->organization->federation->issuers
            $client->organization->federation->rules
```